**Q: I've been doing this twenty years and I like seeing a few approaches side by side. Will the rebalance skill in Claude for Financial Advisors give me options and tell me which one it prefers?**

By default you get one plan, and it comes with no preference attached. The portfolio-rebalance-review skill's instruction is "One plan, not a menu of approaches." Claude is told not to draft a second or third plan unless the advisor asks for one, and the close of the review (Step 6) offers that, so you can request alternatives there.

Every row of the plan is presented as a draft for the advisor to weigh, never as a recommendation or as advice. The skill's stated reason is that the advisor owns suitability and best execution.